The numbers on a software tester's crypto records do not add up. One coin shows a balance below zero, a sale appears with no record of the original purchase, and several transfers have no price attached. He does not know how many more such gaps are hiding in the data.

These are reconciliation issues, and the Summ connector on the Claude marketplace names all three as examples: missing purchase history, negative balances and unpriced transactions. Summ is a service that turns exchange, wallet and blockchain history into crypto tax reports, and its connector gives an AI assistant direct access to the user's account. According to the listing, once the account is connected the tester can ask the assistant to find these issues and then work through them, using plain-language requests instead of clicking around the interface.